**We have one Kubernetes and one Docker Compose install of self-hosted Claude Managed Agents. How does each learn about our in-house certificate authority?**

If your own certificate authority signed the certificate of a Model Context Protocol (MCP) host, save the authority's certificate as `ca.pem`. Each install then picks it up in its own way:

- **Kubernetes:** through the ConfigMap named by `server.trustedCA.configMapName` in the server values file.
- **Docker Compose:** through the file named by `SSL_CERT_FILE` in `.env`.

Where either setting already has a value, add the certificate to the existing ConfigMap's `ca.pem` or to the existing file.

Timing is the same on both. Give the server the certificate first, and after that add the host to `mcp.allowed_hostnames` and apply that change.